**What happens when a review finds a missing section**

Imagine that Claude has written a draft according to `STYLE_GUIDE.md`, and its checklist review shows a required section missing and an example in a nonstandard format. The instructions tell it to record each problem with a specific section reference, revise, and go through the whole checklist again, which also covers terminology consistency. Finalizing and saving wait until all requirements are met. These five steps (draft, review, fix and re-review, proceed only when compliant, finalize) make up the "Content review process," a sample workflow for script-free Agent Skills on Claude Platform.